**A second try after "unauthorized", and no third**

Kwame builds a portal where accounting clients book video consultations. Now and then Zoom answers his scheduling request with "unauthorized", and he has to decide how many times to try again.

The `createMeeting(tokenBroker, userId, payload)` pattern in the Zoom plugin for Claude, from its guide "Meeting + Webhooks + OAuth Refresh Orchestration", retries only once. Its inner `call()` function gets a token from the broker (the central token cache) and POSTs the JSON payload, with a Bearer token, to `https://api.zoom.us/v2/users/${encodeURIComponent(userId)}/meetings`. The retry logic follows:

```ts
let res = await call();
if (res.status === 401) {
  await tokenBroker.forceRefresh();
  res = await call(); // retry once with fresh token
}

if (!res.ok) throw new Error(`create_meeting_failed:${res.status}`);
return res.json();
```

A 401 triggers `forceRefresh()`, so the second attempt carries a fresh token. If the response is still not OK, the function throws `create_meeting_failed:<status>`. Other failing statuses throw that error without a retry.